**I assumed that if my PreToolUse hook is too big to run, Claude Code blocks the tool call to be safe. Is that right?**

No. When a `PreToolUse` prompt hook or agent hook goes over the 4,000,000-character limit, the hook doesn't run, and a tool call that Claude makes directly isn't blocked. You'll see a message containing `more than 4,000,000 characters`, but the check you were relying on didn't stop the call.

Use a command hook for that check instead, since command hooks have no such limit. This behavior describes tool calls Claude makes directly. A call made from code in Code Mode is a separate case, covered by the Claude Code error entry "Tool call ran after a hook failed".